`rbac_group_id` is the single path parameter of the Claude API's Delete RBAC Group endpoint. It is a string holding the ID of the RBAC Group to delete, and it fills the last segment of the path:

```
DELETE /v1/organizations/rbac_groups/{rbac_group_id}
```

This beta endpoint serves Claude Enterprise organizations only. Passing the ID of a group with source type `"scim"` (provisioned by an identity provider) does not delete it while a directory is connected.